**Room-block requests left hanging**

A hotel group's agent reserves room blocks through a custom tool. The manager interrupts it, yet two requests remain open and nobody wants them fulfilled.

In Claude Managed Agents (beta), a `user.interrupt` might leave tool calls from a workflow run's thread still waiting on the client. A workflow run is the agent's multi-agent program executing in the background. Each waiting call needs an answer. A call that asks for confirmation is canceled with a `user.tool_confirmation` whose `result` is `"deny"`. An allowed custom tool call is canceled with an error result that explains why, shown here in the Python SDK:

```python
client.beta.sessions.events.send(
    session_id,
    events=[
        {
            "type": "user.custom_tool_result",
            "custom_tool_use_id": event.id,
            "is_error": True,
            "content": [{"type": "text", "text": "Manager canceled this booking."}],
        },
    ],
)
```

Java and PHP name the flag `isError`, while C# and Go use `IsError`.